Status `401` from the Claude Tag API leaves two things to inspect. One is whether the key header went out with the request at all, and the other is whether the value it held is a key the API recognizes. This beta, offered only to Claude Enterprise organizations, reads the key from `x-api-key`, and the kind of key that belongs there is an Enterprise Admin API key.